An organization running Claude Code may deliver tools through managed MCP servers, through plugins it seats itself, and through MCP servers declared in those plugins' manifests. Plugins a person installs also get a say on the tool pool, because whatever the `tool.list` hooks answer becomes the pool for the model and every agent in the session. To stop such a plugin from deleting an organization's tool or changing its wording, those tools keep the entries the organization's own plugin tiers gave them. The built-in mod that enforces this is sec-default, published in anthropics/claude-code under `mods/sec-default`.